**I'd like three teammates on the BAA confirmation, one at a partner's domain. Can I add them once it's accepted?**

No, that plan runs into three limits. On Claude Models on Google Cloud (Anthropic managed), Anthropic emails the record of accepting its Business Associate Agreement (BAA) to the account setup address, and a copy for someone else follows these rules:

- **Count:** You can enter one additional address.
- **Timing:** It must be entered before you accept.
- **Domain:** It must be in the same domain as the account setup address.

When the setup address uses a public email provider, a second address can't be added at all. Also note that if any workspace has a customer-managed encryption key, the record might not be emailed; download the BAA from the **HIPAA compliance** card instead.